**Homegrown scripts and the end of Anthropic's access**

Suppose your own scripts, not CloudFormation or Terraform, created the roles that let Anthropic into your Amazon S3 bucket for Enterprise Frontier Safeguards (beta). Before touching anything, wait for one of two signals: the storage destination's delete completes, or your Anthropic account team says to proceed. Then delete the IAM roles belonging to that bucket. The same principle covers the other tools, since access is always withdrawn by removing the roles with whatever made them.